**How long do old versions, inventory reports and half-finished uploads hang around in an EFS bucket?**

The Terraform file for Claude Platform's Enterprise Frontier Safeguards (EFS) customer-held S3 bucket sets fixed numbers for these. A noncurrent version is one that a newer write or a delete has displaced.

- Retained data under `slab/`, `media/`, `safeguards-data/slab/` and `safeguards-data/media/`: noncurrent versions expire after 3 days.
- Inventory reports under `inventory/` and `safeguards-data/inventory/`: reports expire after 14 days, and their noncurrent versions after 3.
- Whole bucket: incomplete multipart uploads are aborted 7 days after initiation.
- Whole bucket: expired object delete markers are removed.

The four retained-data rules cover noncurrent versions only and set no expiry on current objects. Keep these rules unchanged, since a missing required rule or an added expiry rule fails "Test setup" or a later check.